**Unset status on `anthropic.session.turn`**

The `anthropic.session.turn` OpenTelemetry span, which the Claude API emits for each Managed Agents turn, has an unset status in two cases. One is when a `user.interrupt` event ends the turn. The other is when a new message ends the turn before the agent has given its final response. Unset means that the step stopped without completing (`OK`) or failing (`ERROR`).